Claude Opus 5 doing the work and a pre-release snapshot of Claude Fable 5.1 giving advice formed the executor-advisor pairing that Anthropic ran August 24 to 25, 2026, on its internal agentic-coding benchmark of 370 repository tasks. Each task got five attempts, and each attempt cost $6.21 USD. At the time of those runs, no other measured configuration was as accurate.